The customer's own key is an optional part of Enterprise Frontier Safeguards (EFS). A platform's customer can hold their bucket, in Amazon S3 or Google Cloud Storage, without bringing one. The key matters when the customer needs to be able to revoke it: whoever holds the key can revoke it for the traffic that uses it. That need is one reason for a platform, the business sending the customer's Claude traffic, to set the customer up with their own bucket and key.